A frontend freelancer named Lucía has been hand-writing glue code so that a small interactive form can appear inside a Model Context Protocol (MCP) host. She suspects a maintained library already exists and would also like working samples to compare against.

It does exist. The SDK for MCP Apps, the official extension for interactive user interfaces over MCP, is this package:

```
@modelcontextprotocol/ext-apps
```

Its home is the `modelcontextprotocol/ext-apps` repository on GitHub. The MCP Apps Working Group looks after the package and, alongside it, a reference host, example servers and host integration examples. Lucía can replace her glue code with the SDK and study the example servers for the app side. A colleague who builds a host would look at the reference host and the host integration examples instead.